**Decision guide: sign out, disable, or remove a Claude Enterprise member**

Cutting off a person's access in a Claude Enterprise (claude.ai) organization can mean three different things, and the choice depends on whether they should be able to return.

**Sign them out when current access must end but membership should stay.** The Admin API's beta endpoint `POST /v1/organizations/users/{user_id}/sign_out` logs the member out on every browser and device. It fits a missing device, a security incident, or an investigation where removal is still undecided. It needs the `write:members` scope and the header `anthropic-beta: admin-user-sign-out-2026-10-08`. Its reach is wide: the person's entire Claude account is affected, including sessions in other organizations and on an individual plan. It is no lockout, though, because the seat and role are kept and the member may sign in again immediately.

**Remove them when they should leave the organization.** `DELETE /v1/organizations/users/{user_id}` takes the member out and puts any purchased seat they held back in the pool. It also needs `write:members`. Two cases fall outside it. Holders of an administrative role (`owner`, `membership_admin`, `primary_owner`) can't be removed this way. Where the identity provider manages membership through SCIM provisioning, the call returns 400 and removal happens only in the identity provider.

**Disable their identity provider account when single sign-on is required.** This blocks new sign-ins, and the person still appears in the member list.

One combination deserves attention: a member who is removed while their identity provider account remains active can be re-added by automatic provisioning the next time they sign in.